The `openshell/` demo in claude-quickstarts, which runs Managed Agents sessions in NVIDIA OpenShell sandboxes, has host requirements beyond the other poller demos. Docker must be 28 or later, `openshell --version` must print 0.1.x (0.0.x has a different CLI), and `openshell sandbox list` must succeed. `openshell status` is not a valid gateway check, since it exits 0 with no gateway configured. If `openshell` is missing, the demo's README has a pinned install command, and the `CLAUDE.md` runbook tells Claude to ask before running it because it installs a system package and starts the gateway as a user service.